**Worked example: three requests to the SVG Logo & Icon Maker plugin**

The following cases show how the claude.com marketplace description of SVG Logo & Icon Maker, a plugin for Claude, applies to different requests. SVG is an image format written as code, and svg-export is one of the components included in the plugin.

*Case 1: no artwork exists.* A user wants a badge as a PNG at a particular size. Claude draws the badge as SVG, exports it at the requested size, and supplies the SVG code for later changes. Because the drawing has to end up as a PNG, this is a situation for svg-export, which the listing says to use before the drawing begins.

*Case 2: the artwork is already an SVG.* Another user has a logo in SVG form and needs an EPS file. Claude can take that existing SVG instead of drawing a new one and export it at the size needed. Here svg-export belongs before the conversion.

*Case 3: an export failed visibly.* A third user exported an SVG label to PDF and the result came out black. The listing names a black export as a further reason to use svg-export.

Across these cases the target is always PNG, PDF or EPS. The listing's examples for svg-export run to a logo, icon, badge, sticker, label, sign or diagram.